**Q: I'm updating my resume and want a finished PDF at the end. Is there a Claude plugin for that?**

Yes, it is called LaTeX to PDF, and it is listed in the Claude marketplace at claude.com/marketplace/plugins/latex-to-pdf. Its listing names five kinds of document that you can get as a PDF: a resume, a CV, a cover letter, a paper or a set of slides. LaTeX is the markup in which the document is written before it is compiled into a PDF. You don't have to supply that markup yourself, because the listing says that Claude can write the LaTeX, compile it and give you the PDF. The marketplace page has an "Add to Claude" link.